**A denial after repeated blocks in non-interactive mode**

Repeated blocks from Claude Code's auto mode classifier lead to a prompt for the user. A `-p` run, which is non-interactive, has no one to answer that prompt when `--permission-prompt-tool` isn't set, so Claude Code denies the call. In OpenTelemetry data the denial has `decision` set to `"reject"` and `source` set to `"config"`, with no `classifier_verdict` attribute, so a query that filters on `classifier_verdict` being `"block"` misses it. The record is a `claude_code.tool_decision` event.